To keep a large language model from pushing changes to production by itself, Block puts two gates between an AI agent's code and a deploy. First come the company's security checks, which the change must pass; after that, two humans must give approval. Agents can still write the code changes. Bradley Axen, who leads AI capabilities at Block, called the human step a dual-approval layer in an October 2026 interview with Anthropic and said it makes a solo push by an LLM impossible.